A startup's lead developer wants her application to load the Anthropic SDK for Ruby from its repository code instead of a published gem version. The CONTRIBUTING.md of anthropics/anthropic-sdk-ruby gives two ways of using the repository from source.

The first installs via git, with one line in the application's `Gemfile`:

```ruby
gem "anthropic", git: "https://github.com/anthropics/anthropic-sdk-ruby"
```

The second references a local copy. She clones the repository to a folder of her choice:

```bash
$ git clone -- 'https://github.com/anthropics/anthropic-sdk-ruby' '<path-to-repo>'
```

Then she points the gem entry at that folder:

```ruby
gem "anthropic", path: "<path-to-repo>"
```

In both cases the gem keeps its name, `anthropic`. What differs is the option: `git:` takes the repository URL, and `path:` takes the location of the clone on disk.